**When Anthropic tested orchestrators on that huge Python corpus, did the lead model invent its own helpers on the fly?**

No. In the defect-search benchmark, inline agents and dynamic workflows were both turned off. The orchestrator, meaning the model that hands out the work, was Claude Fable 5.2, Claude Fable 5.1, or Claude Opus 5.5 at `high` effort. It used Claude Managed Agents multiagent orchestration, specifically the `multiagent_20261001` type, and had exactly one predefined agent available as its subagent. That subagent ran at its own model's default effort and was called once for each of the corpus's 201 parts, with at most 25 calls running at a time. Afterward, one more session with no subagents assembled the findings.